**Q: Which Compliance API event means a user passed re-verification?**

That is `step_up_authentication_succeeded`. The Claude Compliance API's activity feed, `GET /v1/compliance/activities`, records it when a user completes an additional identity check to confirm a sensitive action. Its `method` field names the verification method the user completed and takes one of three values: `"device_key"`, `"webauthn"` or `"unspecified"`.

The failed counterpart is a separate type, `step_up_authentication_failed`. Since `activity_types[]` accepts an array, one request can cover both outcomes:

```
GET /v1/compliance/activities?activity_types[]=step_up_authentication_succeeded&activity_types[]=step_up_authentication_failed
```

A request that uses `activity_types[]` cannot also use `exclude_activity_types[]`.